**How do I get a Claude Agent SDK agent to tell me what it would do without actually doing it?**

Turn on plan mode. In the Python Claude Agent SDK, set `permission_mode="plan"` in `ClaudeAgentOptions`. The agent then writes a detailed plan for the task, executes none of the actions in it, and stops once the plan is created.

```python
from claude_agent_sdk import ClaudeAgentOptions

options = ClaudeAgentOptions(
    model="claude-opus-5-5",
    permission_mode="plan",
)
```

Pass these options to `ClaudeSDKClient` and send your request as usual. Because the agent halts after planning, nothing proceeds until you review the plan and send another query with plan mode removed.